# The life cycle of a Claude Design project in the Compliance API activity feed

The Compliance API's activity feed, `GET /v1/compliance/activities`, returns typed records of events in an organization. Three of those types mark stages in the life of a Claude Design project, and each names its project with a `design_project_id` such as "design_proj_01HX...".

**Creation.** A `design_project_created` activity (schema `DesignProjectCreated`) appears when a project comes into being. Its `creation_method` string says how that happened, and it takes one of four values: "direct", "duplicate", "remix", or "template_from_project". An optional `project_type` classifies the new item as a "project", a "template", or a "design_system".

Three of the four creation methods start from an existing project. For a duplicate, a remix, or a template made from a project, the optional `source_project_id` points back to the original. A directly created project has no origin, so the field is unset.

**Publication.** When a template or design system is published, everyone in its organization can discover it, and the feed records `design_project_published` (`DesignProjectPublished`). The optional `project_type` on this activity is narrower than at creation: it is either "template" or "design_system".

**Deletion.** The last stage is `design_project_deleted` (`DesignProjectDeleted`). It reports that a project was deleted and identifies it by `design_project_id`. It has no `project_type` field, so a reader who wants the type of a deleted project has to look for it in another activity with the same ID, such as the creation record.

| Stage | `type` | Distinguishing fields |
|---|---|---|
| Created | `design_project_created` | `creation_method`, `source_project_id`, `project_type` |
| Published | `design_project_published` | `project_type` |
| Deleted | `design_project_deleted` | `design_project_id` only |